A memory store can join a Claude Managed Agents session at one moment only, when the session is created. Adding it afterward through `resources.add()` is not supported. The same creation-time mechanism also gives the agent files and GitHub repos, attaching them at startup to the container in which its tools run. All three kinds go in the optional `resources` array of the session create request.